**Local impersonation risk with loopback redirects**

Any local process is able to bind a port and claim to be an OAuth client. For developers of Claude connectors, this matters when a client has registered nothing but loopback addresses as redirect URIs: in that case the MCP authorization spec recommends that the user see an extra warning. The place for it is the connector's consent screen, which the same spec requires to display the redirect URI's hostname in a clear way. The hostname display is mandatory, and the added warning is a recommendation.